A member of a Claude organization who wants to upload a skill they made, drop one they no longer use, or add one for a new task can do all three personally. The condition is that the organization has already enabled Skills; on an Enterprise plan, that means an Owner has switched on Skills together with code execution. After that, the member handles these changes by opening their skills in Claude.